Malik maintains a library catalogue and is exposing its search functions through a Model Context Protocol (MCP) server. When a client asks what the server offers, his first draft replies with a bare JSON array of tool definitions.

The reply needs an envelope. In the MCP 2026-07-28 schema, a server's successful response to a `tools/list` request is a `ListToolsResultResponse`:

```ts
interface ListToolsResultResponse {
  jsonrpc: "2.0";
  id: RequestId;
  result: ListToolsResult;
}
```

All three fields are required. The type builds on `JSONRPCResultResponse`, the general non-error response, and narrows `result` to a `ListToolsResult`. Malik's array belongs inside that object, under `result.tools`. In the schema's examples, the request and its response both carry the `id` value `"list-tools-example"`.